# Quality control for scANVI cell type predictions

Label transfer with scANVI assigns cell types from an annotated reference atlas to unannotated query cells. In Anthropic's knowledge-work-plugins repository, the bio-research plugin's scvi-tools skill has a label transfer reference that offers two ways to check those assignments: filtering on confidence and validating against known marker genes.

Both checks depend on columns written during prediction. The reference's `transfer_labels` pipeline function fills `obs["predicted_cell_type"]` from `scanvi_query.predict()`. It then calls `predict(soft=True)` for prediction probabilities and stores each cell's highest value as `obs["prediction_score"]`. A third column, `obs["confident_prediction"]`, records whether the score is at or above the function's confidence threshold, which defaults to 0.5. The query cells' latent representation goes into `obsm["X_scANVI"]`.

**Confidence filtering.** The standalone filtering example sets its cutoff at 0.7. Cells scoring 0.7 or more form the high-confidence group and cells under 0.7 form the low-confidence group, and the example prints the size and percentage of each.

```python
confidence_threshold = 0.7

high_conf = adata_query[adata_query.obs['prediction_score'] >= confidence_threshold].copy()
low_conf = adata_query[adata_query.obs['prediction_score'] < confidence_threshold].copy()
```

**Marker validation.** Three cell types are paired with known markers: CD3D and CD3E for T cells, CD19 and MS4A1 for B cells, and CD14 and LYZ for monocytes. For each type, the code selects the cells predicted as that type and prints the mean expression of each marker. A type with no predicted cells is passed over, as is any gene missing from `adata_query.var_names`.

```python
markers = {
    'T cells': ['CD3D', 'CD3E'],
    'B cells': ['CD19', 'MS4A1'],
    'Monocytes': ['CD14', 'LYZ']
}

for ct, genes in markers.items():
    ct_cells = adata_query[adata_query.obs['predicted_cell_type'] == ct]
    if len(ct_cells) > 0:
        for gene in genes:
            if gene in adata_query.var_names:
                expr = ct_cells[:, gene].X.mean()
                print(f"{ct} - {gene}: {expr:.3f}")
```